Upgrading a working model from Claude Fable 5 to Claude Fable 5.1 or 5.2 invalidates an Opus advisor, and the same happens from Claude Mythos 5 to Mythos 5.1 or 5.2. At version 5, the working model (executor) may consult `claude-opus-5`, `claude-opus-5-5` or `claude-opus-5-6`, as well as any Mythos or Fable model at 5, 5.1 or 5.2. After the upgrade, an Opus ID in the tool definition's `model` field yields a `400 invalid_request_error`. Both behaviors come from the pairing rules of the beta advisor tool on the Claude API.